**Q: Did Lokalise go all in on Claude as its only translation model?**

No. After evaluating multiple AI models, the localization platform Lokalise selected Claude as one of its five translation engines. The choice rested on Claude's performance in testing across language pairs, meaning combinations of a source language and a target language, such as English to Portuguese or Japanese to English. In the case study on claude.com, Lokalise CMO Etgar Bonar said: "Claude ranked number one of the models that we tested, consistently delivering the best results across all benchmark metrics." The version that Lokalise integrated into its orchestration platform was Claude 3.5 Sonnet.